**Q: I'm new to Managed Agents on the Claude API and want my first deployment request to be as small as possible. What do I really have to send?**

A `POST /v1/deployments` body (Create Deployment, in beta) needs four fields: `agent`, `environment_id`, `initial_events` and `name`. The `name` is a human-readable label of 1 to 256 characters, so an empty string won't do. You can leave out `async_tools` and `budget`, because both are optional. A minimal body, with placeholders for your own IDs, looks like this:

```json
{
  "agent": "YOUR_AGENT_ID",
  "environment_id": "YOUR_ENVIRONMENT_ID",
  "name": "Changelog drafter",
  "initial_events": [
    {
      "type": "user.message",
      "content": [{ "type": "text", "text": "Draft the changelog." }]
    }
  ]
}
```